`detail`, a sub-field of the `image_url` content part, is ignored by Claude's OpenAI SDK compatibility layer, while the `url` sub-field next to it is fully supported. Images therefore reach Claude when they are placed as `image_url` parts in the `content` array of a `user` message. Two other part types fail outright in that array: `input_audio` and `file` each return a 400 error, because the layer supports neither audio nor file inputs.